Settings > Your Claude is where users manage Claude's memory. From there, a user can review memory, edit it, or turn it off. Claude's memory is the feature that keeps what Claude remembers as separate entries, each filed under a category and updated by Claude while the user talks.